**Letting `claude plugin validate` check a mod's state declarations**

After a Claude Code mod declares its `$.state` values in a TypeScript declaration file, the validator still has to be told where that file is. To have `claude plugin validate` compare the mod's code with those declarations, the author adds the file's path to the plugin manifest at `.claude-plugin/plugin.json`. The path goes in a field named `types`. For a declaration saved as `types/index.d.ts` in the plugin directory, the added line is:

```json
"types": "./types/index.d.ts"
```